**With `max_retries=10`, background jobs in the sample Python async tool loop are safe from API errors, right?**

Only from short ones. Anthropic's sample loop for async tools on the Claude Messages API raises the SDK's default of 2 retries:

```python
client = anthropic.Anthropic(max_retries=10)
```

Those 10 retries usually take under a minute, or longer if the API says how long to wait. The loop ends if the last retry fails too. It also ends on an error that the SDK doesn't retry. In both cases, the program's `finally` block, its cleanup step, stops the work of each running call and ends the call with a `failed` result in `messages`. By default, then, an outage that outlasts the retries stops your background jobs.